A migration checklist for moving Claude API code behind a Google Cloud project, with Anthropic still operating the service, has a long "leave alone" column. Request bodies stay, streaming stays, response handling stays, and the `anthropic-version` and `anthropic-beta` headers stay. Model IDs such as `claude-sonnet-5-6` and `claude-opus-5-6` also remain untouched, so nobody should add a prefix or an `@` date separator to them. The URL belongs in the "change" column. These rules describe Claude Models on Google Cloud (Anthropic managed), where some features have their own availability limits.